**`pause`, `unpause`, `run` and the other deployment methods**

`pause`, `unpause` and `run` are three of the six methods on `client.beta.deployments` in the Python and TypeScript SDKs for Claude Managed Agents (beta). The other three are `create`, `update` and `archive`. The runs of a deployment are not nested here; they form their own resource, `deployment_runs` (TypeScript: `deploymentRuns`). Go method names for deployments are not yet documented.

```python
# Python
client.beta.deployments.create
client.beta.deployments.update
client.beta.deployments.pause
client.beta.deployments.unpause
client.beta.deployments.archive
client.beta.deployments.run
```